Amara, a platform engineer, limited her review agent's file reading to one project folder, but she is unsure whether its text searches and file listings stay inside that folder too.

Claude Code applies Read rules to Grep and Glob only best-effort, so the Claude Cookbook's scheduled repository reviewer adds a `PreToolUse` hook, a callback that can deny a tool call. In the Claude Agent SDK for Python it goes into `ClaudeAgentOptions`:

```python
hooks={
    "PreToolUse": [
        HookMatcher(matcher="Read|Grep|Glob", hooks=[deny_reads_outside_repo(repo)])
    ]
},
```

The pipe-separated matcher covers all three read tools. `deny_reads_outside_repo(repo)` is the recipe's own function and returns an async callback. That callback denies any path that resolves outside the repository, and any Glob pattern that starts with `/` or `~`, carries a `..` segment, or contains `{`. It returns `{}` otherwise. A denial has this shape:

```python
{
    "hookSpecificOutput": {
        "hookEventName": "PreToolUse",
        "permissionDecision": "deny",
        "permissionDecisionReason": reason,
    }
}
```